**What goes into the letter when I run `/legal-clinic:status client`?**

Four things. The `status` skill in the legal-clinic plugin from Anthropic's anthropics/claude-for-legal repository has the client update explain what has happened since the client last heard from the clinic, what happens next and when, what the client needs to do (if anything), and how to reach the clinic. Its letter template labels these parts "What's happened," "What's next," "What you need to do" and "How to reach us." When no action is required, the template suggests saying so directly: "Nothing right now — we'll let you know when we need something from you."